**Troubleshooting: Claude's bounding boxes don't line up with my image**

*Symptom.* You send an image to the Claude API, ask for pixel bounding boxes, and the boxes are shifted or scaled when drawn on your file. Check these causes.

**The image was resized although both sides looked small enough.** This is the most frequent cause. Besides an edge limit, each model has a budget of visual tokens, the units that measure an image's cost. On the standard resolution tier, a 1075×1520 scan (A4 at 130 DPI) is under the 1,568 px edge limit but costs `39 × 55 = 2145` tokens, over the 1,568 allowed. Claude processes it at 924×1307.

**You assumed the long side shrinks to the edge limit.** The token budget sets the size for nearly every photo and screenshot, and the edge limit decides only for elongated shapes like panoramas or tall phone captures. A standard-tier model turns 1920×1080 into 1456×819. Code that expects 1568×882 misplaces every coordinate.

**You divided by the padded size.** After any resize, Claude adds empty padding at the bottom and right to reach a multiple of 28 pixels, and it pads unresized images too. For the scan above, 924×1307 is padded to 924×1316. Use 1307 in your arithmetic, because 1316 introduces a small scaling error.

**The input was a PDF.** With PDF support, the server rasterizes pages at dimensions outside your control, so coordinates can't be mapped back to the page reliably. Render the pages to images yourself and resize them before uploading.